`#if defined(WIN32)` is the guard on the Windows-only controllers under `IMeetingService` in the Zoom Windows Meeting SDK, according to the Zoom plugin's singleton hierarchy guide in Anthropic's knowledge-work-plugins repository. The guarded group includes `IMeetingUIController`, `IMeetingRemoteController`, `IMeetingH323Helper`, `IMeetingPhoneHelper`, `IClosedCaptionController`, `IZoomRealNameAuthMeetingHelper`, `IMeetingSignInterpretationController`, `IEmojiReactionController`, `IMeetingAANController`, `IMeetingWhiteboardController`, `IMeetingDocsController`, `IMeetingPollingController`, `IMeetingRemoteSupportController`, `IMeetingIndicatorController` and `IMeetingProductionStudioController`. Each of these fifteen is a Level 2 leaf in the SDK's singleton tree.